**I run coding workshops in Lagos, Accra and Cairo and want to expand. Which countries in North and West Africa can get Claude?**

All three of your current cities are covered, since Nigeria, Ghana and Egypt are supported locations for Claude. Elsewhere in North Africa, Claude can be accessed in Algeria, Morocco and Tunisia. The other supported West African countries are Benin, Burkina Faso, Cabo Verde, Côte d'Ivoire, Gambia, Guinea, Guinea-Bissau, Liberia, Mauritania, Niger, Senegal, Sierra Leone and Togo. That comes to nineteen countries across North and West Africa. In the Claude Help Center article "Where can I access Claude?", Côte d'Ivoire sits between Italy and Jamaica, not among the C entries.